**PHP and Go developer here: do our SDK repos have refusal-fallback programs, or just Python and TypeScript?**

*Smaller languages usually get skipped, so I'm not hopeful.*

Both are covered. Runnable example programs for refusal fallback, meaning falling back after a refused request, including use of the `fallbacks` parameter, sit in the `examples/` folder of seven Anthropic SDK repositories: Python, TypeScript, Java, Go, Ruby, C# and PHP. Yours are `https://github.com/anthropics/anthropic-sdk-php` and `https://github.com/anthropics/anthropic-sdk-go`. Rust is the lone exception. The Anthropic Rust SDK repository has an `examples/` folder as well, but the refusal-fallback programs are not among its contents.